**Claude Tag bundles on public Slack channels**

A Claude Tag bundle attached to a public Slack channel hands its access to anyone who joins that channel. Most Slack workspaces let anyone join a public channel. As a result, the channel's join policy becomes the effective access control for whatever the bundle grants. Elevated credentials therefore belong in private channels and shouldn't be attached to public ones.